**All I've got is a Linux box, no Kubernetes. Can it host the MCP tunnel stack for Claude Enterprise?**

Yes, use Docker Compose, which is the setup path for deploying on a Linux host. The other path is the Helm setup, which covers four tools: Helm, Argo CD, `kubectl apply`, and Kustomize. Should you later deploy with `kubectl apply` or Kustomize, note that the method affects your certificate choice. Both require your own server certificate, meaning you create the certificate authority (CA), an Owner adds it in claude.ai, and you issue and renew the certificate for the stack's proxy. For a new install, follow the setup for your chosen path from its start.